A golf course's developer has been generating access tokens by hand and pasting them into the agent that rearranges tee times after rain delays. She wants the agent to obtain its own.

With self-hosted Claude Managed Agents, the mechanism is the workload authorization grant. The deployment signs a JSON Web Token (JWT), presents it to an OAuth authorization server, and receives an access token for the MCP server that hosts the tee-time tools.

Two people have setup work. The authorization server's administrator establishes trust in the deployment, starting with its issuer URL and key set from the deployment's operator. The MCP server's owner publishes metadata and checks each token before acting. Before either begins, confirm that the authorization server can make every grant check on each request. If it can't (Keycloak excepted), or if either server serves several tenants, don't accept grants. The operator asks their Anthropic account team first.